Advertisers who want to run streaming TV ads from within Claude can find a self-serve platform for it on the Claude marketplace. That platform offers 500+ premium channels and presents itself with the line "Plan, launch and measure TV ads wherever you use Claude." Its name is Vibe.co, and the address of its listing is claude.com/marketplace/plugins/vibe-co.